The URL https://platform.claude.com/docs/en/release-notes/system-prompts/overview#claude-opus-4-8 leads to the published system prompt for Claude Opus 4.8. The text shown there is the prompt that this model version uses on claude.ai and in the Claude apps, and anyone can read it. The `#claude-opus-4-8` anchor at the end of the address points to the entry for this particular model.